**A Conversation About an Inherited Eval**

Priya had been asked to tune a prompt for a Claude API summarizer using an eval left by a previous team: 900 cases, a runner and a grader. She planned to start hillclimbing, meaning repeated rounds of editing the prompt and re-scoring it.

"Has it run recently?" Tomas asked.

She wasn't sure, and she suggested reviewing the grader's logic first.

"Run it end-to-end on a handful of cases before that, or find a recent results file," he said. "Plenty of arguments about eval quality turn out to be about code that doesn't currently run."

Priya pointed out that she had always treated the eval health checklist as a tool for people writing evals. Tomas agreed that this was one of its two jobs: for a new eval, its items are construction requirements that the runner, grader and case set meet by default. "You have the other job. For an existing eval, it's the verification pass you finish before building on top of it."

"How wide is that pass?"

He listed five areas: task design for the cases, harness design for the scaffolding, metrics hygiene for cost and latency measurement, grader design for the scoring, and whether there was enough signal to detect the change she wanted.

The 900 cases worried her most. Tomas said that a script over the full set and a close read of a sample came first. Because the set was beyond a few hundred items, she could add a per-case LLM auditor: one isolated model call per case with a tight audit prompt, structured verdicts aggregated afterward, at roughly 900 cheap-model calls.

"And if I skip all this?"

"If the eval is broken, each round multiplies the misdirection. You'd 'improve' an artifact and ship nothing."